BillingMart's MCP server has tools beyond those for invoices, clients and reports. Its Claude marketplace listing also shows these names:

```
charge_saved_method
activate_live_gateway
billing_status
ai_credits_status
automation_upcoming
create_api_key
cancel_workspace_deletion
```

The listing states as a general rule that actions which send communications or move money become requests for human approval in BillingMart.